# Worked example: which file uploads prompt in Claude Code

Dana uses Claude Code in an interactive terminal session, and her setup meets the requirements of the file transfer beta. She has a ticket tracker connector that supports file transfers, added in claude.ai from the Anthropic Directory, which is the kind of connector the feature works with. She also has Google Drive connected.

**Monday morning, `dontAsk` mode.** She types:

```text
Attach ./reports/q3-summary.pdf to the ticket I opened today
```

The file is well under the 499 MiB limit, yet the transfer fails. This is the first file going from her computer to that connector, which needs approval, and in `dontAsk` mode that first transfer fails.

**Monday afternoon, auto mode.** She repeats the request. Claude Code shows a permission prompt, as it would in `bypassPermissions` mode, and she approves it.

**Tuesday, a new session on the same computer.** Dana sends a second file to the tracker. The mandatory prompt covered only the first transfer, so this one can go without a prompt if her permission mode and rules allow it.

**Wednesday, Google Drive.** Her first upload to Drive has no mandatory prompt. Google Drive, Gmail and Microsoft 365 use their own file tools, and every upload to them can proceed unprompted where her mode and rules allow.

**Thursday, a second Directory connector.** The first-transfer prompt applies to each connector separately, so Claude Code asks before her first file goes to the new one.